Dog walkers who use a New York dispatch app keep asking its built-in assistant whether rain is coming, and the assistant cannot see today's conditions. The web search tool on Claude Platform closes that gap by giving Claude real-time web content and returning answers with cited sources.

In the Messages API, the tool is switched on per request by an entry in `tools`. With the Anthropic Python SDK and `claude-opus-5-6`:

```python
client = anthropic.Anthropic()

response = client.messages.create(
    model="claude-opus-5-6",
    max_tokens=4096,
    messages=[{"role": "user", "content": "What's the weather in NYC?"}],
    tools=[{"type": "web_search_20250305", "name": "web_search", "max_uses": 5}],
)
print(response)
```

The type `web_search_20250305` selects basic search, and `"max_uses": 5` allows at most five searches in the turn. The API runs the searches itself. Should an administrator have disabled web search for the organization, this request fails with a 400 `invalid_request_error`.